**Sixteen operations under six tags**

Sixteen endpoint operations, 11 path templates and 6 tags make up the coverage figures for Zoom Docs. A tag is a named group of operations, and the counts per tag are Collaborator 4, Export 2, File Management 5, File Uploads 1, General Access 2 and Import 2. There are fewer path templates than operations because some paths accept several HTTP methods. These figures come from `zoom-docs.md`, the Zoom Docs API reference in the Zoom plugin of Anthropic's knowledge-work-plugins repository.